# Worked example: replacing a community plugin without a claude.ai sign-in

Dana uses Claude Code and signs in by a method other than a claude.ai account. She has a plugin from `claude-community`, the plugin marketplace (catalog) in the `anthropics/claude-plugins-community` repository. That marketplace is deprecated, and its plugins may stop loading, so she wants a replacement.

**Choosing a route.** Switching to a plugin's claude.ai copy is meant for people who sign in with a claude.ai account. Dana's route is to look in the official marketplace or in the plugin author's own marketplace. The same route serves claude.ai users whose plugin isn't on claude.ai or doesn't sync.

**Searching.** She opens Claude Marketplace at claude.com/marketplace/plugins, where the full catalog is searchable on the web. It shows install counts, and some plugins carry the **Anthropic verified** mark. Her plugin isn't written by Anthropic, but the official marketplace is still worth checking: most entries in `claude-plugins-official` are published by partners and other authors, including tool vendors. Anthropic's own share is smaller, with plugins such as `code-review`, `feature-dev`, `commit-commands`, and the language server plugins. The catalog changes often.

**Installing.** The plugin turns out to be in the official marketplace, whose catalog sits in `anthropics/claude-plugins-official` on GitHub. In a session she types the marketplace name after `@`:

```
/plugin install <plugin>@claude-plugins-official
```

**Cleaning up.** With the new copy installed, she disables the old one in her shell:

```
claude plugin disable <plugin>@claude-community
```